Results from a spreadsheet-formula auditor differ from one run to the next, and the developer has the agent's printed plan on screen with no idea where to look first.

That plan is a dynamic workflow in Claude Managed Agents (beta): the phases and agent prompts the agent wrote for a run. The API does not return it, so the printout came from a paid turn and is the agent's own copy, not a record. A review checks four things.

First, find any phase that depends on a list that can be empty, such as "sheets with formulas." Second, read how the prompts define words like "passed" or "confirmed." Third, trace each value a phase returns and note those no later phase uses or checks. Fourth, look at agents meant to judge independently and see whether their prompts keep them from each other's files, since a run's threads share the session's container and files.